Priya leads a software team at a regional bank. Her engineers already use Anthropic's coding tool, and she wants training that goes further and fits their industry. Their calendars rarely line up, so a fixed time slot would be hard to arrange.

A match for her team is "Claude Code for Financial Services: Learn from Boris Cherny, Head of Claude Code", a webinar on claude.com. It is offered on demand. Anthropic describes it as a hands-on session built for FSI engineering teams, FSI being the financial services industry. Its stated target audience is "Technical teams looking to deepen their Claude Code deployments", which fits a group like Priya's that has already started. She can find it at https://claude.com/resources/webinars/claude-code-for-financial-services-boris-cherny and pass the link to her engineers.